**A colleague sent me instructions for registering a Google issuer and writing federation rules in the Claude Console. Before I spend the afternoon on it, does anyone running on Google Cloud get to skip this?**

Yes, one group does: people who use Claude Models on Google Cloud (Anthropic managed). That offering authenticates with Google Cloud credentials, so the Workload Identity Federation (WIF) setup for Google Cloud isn't needed there.

The instructions you received apply when a workload on Cloud Run, Cloud Functions, App Engine, Compute Engine, or GKE exchanges a Google-signed identity token for a short-lived Claude API access token. Check which of the two your team uses. If it's the Anthropic-managed offering on Google Cloud, leave the issuer and rules alone and use your Google Cloud credentials.